The code `linked_organization_spend_limit_reached` covers three situations in Linked billing, the Claude Platform OAuth beta. In the first, the customer's spend through your app has reached the cap they set for it. In the second, the customer's Claude organization has reached its own monthly spend limit. In the third, the customer's account has no credit that can pay. In each case the Claude API refuses the customer-billed request.